"Can we make the pipeline the only thing that decides which code Claude works with?" asks the infrastructure lead at a ticketing platform for concert venues. His team grants GitHub repositories through a Claude Tag Bundle, which gives Claude access wherever the Bundle is attached in Slack, and manages it with the Claude Tag API (beta, Claude Enterprise organizations only). The organization has already limited manual changes, so he assumes that hand edits are blocked.

They are not. A Bundle's write access list and read-only list cannot be locked, and people can still edit them in claude.ai even with manual changes limited. The pipeline has to treat the live lists as something that may differ from its own copy. Retrieving the Bundle's repositories returns both current lists in one request, using an Enterprise Admin API key with the `read:claude_tag` scope, so the pipeline can compare them with what it expects.